An engineering manager wants a ticket-triage agent that the whole department relies on every day. The prototype runs under one developer's Claude Team login, and the manager is tempted to leave it there because that seat includes a monthly allowance for scripted use.

Claude Platform with an API key is the better home for this agent. The allowance is the monthly Agent SDK credit, available starting June 15, 2026, and it is sized for individual experimentation and automation. It belongs to one account and can't be pooled across the organization. When it runs out without usage credits enabled, Claude Agent SDK requests stop until it refreshes. Teams running shared production automation should use Claude Platform with an API key, which gives predictable pay-as-you-go billing and comes without a monthly credit.